**Decision guide: choosing a creation tool from the Powered by Claude directory**

Several businesses in the Powered by Claude directory on claude.com turn an idea or a design into something finished. The right starting point depends on the input at hand and the output wanted. Each description follows the company's own listing.

**If the input is a description in plain English and the goal is a full app,** look at Anything. It is a conversational coding platform that produces production-ready apps, handling mobile, web, design, AI, backend, databases, auth, hosting and payments.

**If the goal is an app or website made by chatting,** Bolt.new creates both through AI chat.

**If an organization needs a web application quickly,** Base44 is aimed at rapidly building secure, AI-powered web applications.

**If the builder wants visual control and no code,** Bubble pairs AI with visual development so that anyone can launch web and mobile apps without writing code.

**If the input is an existing design,** Builder.io is a visual development platform that transforms design into production-ready code using AI. It connects to Figma, to any Git provider, and to a team's backend through MCP and native integrations, and it leverages Anthropic to help teams generate and edit UI components.

**If the output is a presentation or document rather than an app,** Gamma describes itself as an AI design partner for presentations, websites, social media and documents. Its listing reports that over 50 million users create 700,000 presentations and assets daily.

Websites appear under both Bolt.new and Gamma, so a website project has candidates in more than one group.